The seo-ai-visibility audit checklist in Anthropic's Small Business plugin poses five content questions. Does each page answer something a customer would actually type or ask out loud? Are price range, service area, hours and what is included stated plainly, or buried in marketing prose? Is anything contradicted elsewhere on the site? The checklist calls two different phone numbers common and costly. Is anything out of date, such as prices, staff, service areas or the copyright year? Finally, does each real service have its own page, or does one page list everything?